An animation studio's pipeline engineer copies an environment key generated in the Console onto the render-farm machines that will act as agent workers. The workers point at the AWS endpoint and cannot authenticate, even after he generates a fresh key.

A new key of the same kind won't help. The studio uses Managed Agents on Claude Platform on AWS, Anthropic's service delivered through AWS infrastructure, and Console-generated environment keys don't work against the AWS endpoint. Workers for a self-hosted environment authenticate differently on this platform. They use IAM/SigV4 (AWS identity with signed requests) or an API key from the AWS Console, plus the managed policy named `AnthropicSelfHostedEnvironmentAccess`.

So the engineer drops the environment key, gives the workers one of those two credential types, and puts that policy in place. This is among the three ways Managed Agents on AWS departs from the first-party Claude API.